# How Claude Code chooses the model for a resumed session

Claude Code can reopen an earlier session with `claude --resume` or `claude --continue`. The normal rule is continuity: the reopened session runs on the model it was saved on. To pick a different one at resume time, pass `--model` or set the `ANTHROPIC_MODEL` environment variable:

```bash
claude --continue --model opus
```

In some cases Claude Code sets the saved model aside and applies its usual priority order instead. That order ranks `/model` first, then the `--model` flag, `ANTHROPIC_MODEL`, the `model` field in settings, and finally `ANTHROPIC_DEFAULT_MODEL`. The cases include the following.

**Environment variables.** An alias variable such as `ANTHROPIC_DEFAULT_OPUS_MODEL` triggers the priority order. So does `ANTHROPIC_DEFAULT_MODEL` under the conditions where it applies: whenever that variable sets your starting model, resumed sessions start on it as well.

**An unusable saved model.** The model may have been retired, or excluded by `availableModels`, the allowlist that administrators use to restrict model selection.

**Provider-specific IDs.** Amazon Bedrock, Google Cloud's Agent Platform, and Microsoft Foundry identify models by provider-specific deployment IDs rather than Anthropic model IDs, so sessions resumed there follow the priority order.

**Two alias settings.** With `model` set to `haiku`, a session saved on a Haiku or Sonnet model follows the priority order. Once `haiku` resolves to Haiku 5.5, for instance, a session saved on Haiku 4.5 comes back on Haiku 5.5. With `model` set to `opusplan`, the mode that uses `opus` during plan mode and `sonnet` for execution, the same happens to a session saved on an Opus or Sonnet model.

Running `/status` inside the session shows which model it ended up on.